**As product counsel, I'm often asked about features before they launch. I believe Claude's Legal plugin can check something that is still only a proposal. Have I got that right?**

You have. The Legal plugin includes a skill named compliance-check, which runs a compliance check on a proposed action, a product feature or a business initiative. According to the plugin's marketplace listing, the check surfaces three things: applicable regulations, required approvals and risk areas. Product counsel is one of the groups that the plugin is built for, along with commercial counsel, privacy/compliance teams and litigation support teams. The listing says that all outputs should be reviewed by licensed attorneys.